Error results on calls have more than one origin in a Claude Managed Agents session with async tools (beta, header `managed-agents-2026-04-01`). Your application can send one, but a call also gets an error result when the server closes it, such as at an interrupt. A denied call gets one too, as does a built-in or MCP call that fails. When the work behind the call must not continue, stop it in your own code.